The auxi plugin for Claude has several prerequisites. The user needs an active auxi license and Microsoft PowerPoint. In PowerPoint, the auxi add-in has to be installed, running and signed in, and a presentation has to be open. These requirements apply because the plugin lets Claude work directly in that open presentation through the add-in.